The eli5 skill, from the eli5 plugin in the GitHub repository anthropics/claude-plugins-community, is invoked with a slash command, `/eli5`, followed by the topic to be explained. The plugin's README gives this example:

```
/eli5 how does DNS work
```

Inside the skill's file, eli5/skills/eli5/SKILL.md, the topic is taken in through a single line placed after the instruction to Claude:

```
Topic: $ARGUMENTS
```